# Design note: measuring what the memory tool saves

**Goal.** Quantify the benefit of the Claude API's memory tool, `memory_20250818`, a client-side tool through which an agent keeps files under `/memories` across sessions. The design is the one used by the Python demo in the Claude Cookbook's context engineering notebook (published March 20, 2026).

**Method.** Run one follow-up task twice, with the same prompt and `max_turns=12`, and vary the storage backend. `run_research_session` and `MemoryToolHandler` are defined in the notebook, and `memory` is the handler that an earlier session wrote its notes to.

```python
empty_memory = MemoryToolHandler()
memory_s2_without = run_research_session(
    S2_TASK, memory_handler=empty_memory, max_turns=12, label="memory/s2-without",
)
memory_s2 = run_research_session(
    S2_TASK, memory_handler=memory, max_turns=12, label="memory/s2-with",
)
```

**A prompt that suits both runs.** `S2_TASK` asks for a synthesis of eight model organisms and adds: "Use information from /memories for organisms already covered there; read source documents for any organism not yet captured." The sentence sends the agent to its notes for covered material and to the documents only for what is missing. With an empty directory everything is missing, so the same wording serves as the baseline.

**Metrics.** Compare the number of file reads and the context size between the two runs.

**Recorded result.** The earlier session had left a notes file of roughly 3,000 tokens on four organisms. The run with access viewed that file and then read only the Drosophila, zebrafish, naked mole-rat and rhesus reviews, passing over four documents of about 27,000 tokens each. Its context stood at 170,401 tokens once those reads were done. The empty-memory run stood at 332,824 tokens after reading all eight. These numbers describe one recorded pair of runs on this task.